The value from `stream.Current()` on a Claude Managed Agents session stream has type `anthropic.BetaManagedAgentsStreamSessionEventsUnion` in the Anthropic Go SDK (beta). Its `EvaluatedPermission` and `ID` fields are readable right away, with no conversion to a concrete event type. The loop therefore tests each event for an `ask`, meaning a tool call paused for the client's decision, and then runs the `AsAny()` type switch on that same event.

```go
current := stream.Current()
if current.EvaluatedPermission == anthropic.BetaManagedAgentsAgentEvaluatedPermissionAsk {
    // confirm using current.ID
}
switch event := current.AsAny().(type) {
case anthropic.BetaManagedAgentsAgentToolUseEvent:
    fmt.Println(event.Name)
}
```